To show what teams can build with Claude on Google Cloud, Anthropic and Google Cloud planned a one-hour online session for 10:00–11:00 AM PT on November 17, 2026. Attendees were told they would watch an agent come together one step at a time and see how setup and governance are handled in their Google Cloud project. Questions were to be answered live through the chat. The session was announced under the name "Build Agents with the Claude Platform on Google Cloud."